**Data handling in Binder Gauntlet's cluster guide**

Binder Gauntlet's cluster guide (anthropics/life-sciences) says that when the targets are the user's own, the work volume holds confidential material: target files, every candidate sequence and model, and the scores. It advises putting the namespace and its storage where such material may live, and removing the volume when the campaign is archived. The model receives only what the Claude Code session reads, namely job status, log tails, and the tables and files it opens. The bulk stays on the volume or the shared filesystem.